`anthropic-workspace-id` is the Claude API request header that is required when the credential is a Developer API key scoped to the organization. Its value is the ID of the workspace that the request runs in:

```http
anthropic-workspace-id: wrkspc_01AbCdEfGhJkLmNpQrStUvWx
```

The ID above is an example. A client SDK does not fill this header in. It sends the authentication, version and content-type headers, and leaves the workspace header for the developer to pass.